Mac users without administrator rights may be asked for an administrator's credentials when Claude Desktop is about to update, including in Claude for Government deployments. Work doesn't have to stop: choosing **Cancel** dismisses the prompt, though it comes up again later. Starting with version 18.57950.0, the app itself may first display **Update with admin password** or **Claude needs an administrator to update**, and the system prompt follows after the user launches the update from that notice. The wording of the macOS prompt is **An update is ready to install. Claude is trying to add a new helper tool.**